An esports match-recap service, written in Python, asks SPIRE for one identity token for its statistics provider and another for the Claude API. The developer wants Anthropic to honor only the second.

The `audience` field of a Workload Identity Federation rule does this job. A JWT-SVID, the signed token that SPIRE issues, carries an `aud` claim that the caller supplies at fetch time. When the rule requires an audience, Anthropic rejects SVIDs issued for other relying parties. Always set it, and use an identical value on both sides. In the rule:

```json
"match": {
  "subject_prefix": "spiffe://prod.example.com/ns/recaps/sa/writer",
  "audience": "https://api.anthropic.com"
}
```

In the SPIFFE Workload API call, using py-spiffe:

```python
from spiffe import JwtSource

jwt_source = JwtSource()
svid = jwt_source.fetch_svid(audience={"https://api.anthropic.com"})
```

If spiffe-helper fetches the token and writes it to a file instead, configure spiffe-helper with that same value.